**If I revoke a developer's page access, do Compliance API calls stop?**

*We're removing Can view on the claude.ai Security posture page from the engineer who built our Compliance API script. I assume the script's Security posture calls will begin failing as a result. Correct?*

That removal won't cause failures. When the Compliance API answers a call, it does not check any member's access to the Security posture page, so changing who has **Can view** or **Can manage** affects the page in claude.ai and not the API's answer.

What does affect the API is the page's on or off state. If someone uses **Turn off Security Center**, the Compliance API's Security posture endpoint returns 404 for that organization until the page is turned on again.